**My MCP server declares `listChanged`. When a resource is added or removed, I should broadcast the notification to every connected client, right?**

Not to every client. Under the Model Context Protocol (MCP) specification version 2026-07-28, a server that declared the `listChanged` feature of its `resources` capability SHOULD send `notifications/resources/list_changed` when the list of available resources changes, and the recipients are the clients that have opened a `subscriptions/listen` stream with `resourcesListChanged: true`. The message looks like this:

```json
{
  "jsonrpc": "2.0",
  "method": "notifications/resources/list_changed",
  "params": {
    "_meta": {
      "io.modelcontextprotocol/subscriptionId": "listen-1"
    }
  }
}
```

From the client's side, hearing about list changes starts with opening that listen stream and setting `resourcesListChanged` to `true`.